Enterprise Frontier Safeguards (EFS) limits which Claude Platform features a workspace accepts. Once EFS is on, the workspace refuses some features, and new Claude Managed Agents sessions are one example. Sessions created earlier are affected too: they stop accepting new messages. An admin turning EFS on for an existing workspace should therefore account for any Managed Agents sessions already in use there.